**The `execution_identity` field of a Bedrock agent**

`execution_identity` is a top-level field in the example agent object that the beta Archive Agent endpoint returns for Claude Managed Agents on Amazon Bedrock. It is an object with two keys, a `role_arn` and a `type` of `aws_role`:

```json
"execution_identity": {
  "role_arn": "arn:aws:iam::111122223333:role/ExampleAgentRole",
  "type": "aws_role"
}
```

The role shown, `ExampleAgentRole`, differs from the `ExampleRole` that the same response lists under `created_by`.